With async tools, a Claude Messages API feature in which an application marks a slow call as running and delivers its outcome later, Claude has three things it can do during the run. It can call the application's other tools, it can tell the user what's happening, and it can answer the user's next message. An application that doesn't use the feature holds Claude back: no tool result from a turn reaches Claude until the slowest call of that turn has returned.